How much did a linked customer pay, and at what rates? The Claude Console's User profiles page doesn't say. In Claude Platform OAuth linked billing, currently in beta, customer-paid requests show up there only as additions to **Requests** and **Tokens**. The money figure on the page is your own cost for the profile's requests, taken before any credits from Anthropic are applied, and it is labeled **Your spend**.